Every month, Daniel's company starts a new group of sales hires on the same series of live classes, and he wants them delivered through an iOS app. He does not want each class configured from scratch, and the instructor needs to run the room.

"Training cohorts" is the matching entry in the iOS Video SDK scenarios of the Zoom plugin, a partner-built Claude plugin in Anthropic's knowledge-work-plugins repository. A cohort here is a group that takes classes together. The scenario lists session templates for cohort classes and facilitator controls. On the engineering side, it names multi-scene layout handling with predictable lifecycle cleanup.

Daniel's brief to his developers can follow that outline: templates for the classes, controls for the facilitator, layout handling that works across multiple scenes, and cleanup that behaves predictably over the lifecycle.